"Video Not Displaying" is the Zoom plugin's name for a Zoom Video SDK web problem in which a video element is created but shows black or nothing. Its Video SDK troubleshooting guide lists three causes. The app may not be listening to the `peer-video-state-change` event, it may be calling the deprecated `renderVideo()` instead of `attachVideo()`, or it may never append the returned element to the DOM.